**From eval script to pull request check**

To turn a quick test of a Claude prompt into a pass or fail on a pull request, the eval script runs first and its output is stored as JSON. That output is then compared with the minimum passing score, and the results are posted as a pull request comment. Failing the check comes last, and happens only when the score falls short. GitHub Actions is one option rather than a requirement, since any continuous integration system that can execute the script will do. This sequence is the CI workflow for a smoke eval.